Bertrand's gardening assistant quotes from a planting guide that he split into large chunks. The quotes come back as whole chunks, never a single sentence, and he has been stripping them from the chat history for fear of inflating his token counts.

Both observations concern `cited_text` in the Claude Messages API's `content_block_location` citation. The field always equals `content[start_block_index:end_block_index]` joined together: the full text of the cited blocks. The text block is the minimal citable unit, so `cited_text` is never a substring of one block. For shorter quotes, Bertrand needs to split the guide into smaller blocks.

The stripping step can go. This `cited_text` is not counted toward output tokens, and it is not counted toward input tokens when it is sent back in subsequent turns of the conversation.